Away from his desk, Idris is steering a Claude Code session from a remote client. He wants help with the Claude API and tries the slash command that he normally uses for it, but it won't run from there.

This was a deliberate change. On September 29, 2026, Claude Code 2.1.285 changed `/claude-api` so that it can no longer be run from Remote Control clients, the clients used to control a session remotely. Retrying the command from the same client won't help, because the restriction is tied to where the command is issued.

Idris should run `/claude-api` directly in Claude Code rather than through Remote Control. If he plans to step away in the middle of API work, he can run the command at his desk before he leaves.